**Write access versus permission to run payroll**

Being able to write to a payroll system does not amount to permission to run payroll. Undoing a submitted run is no easier in QuickBooks Payroll than it is in Gusto, so the two systems get identical treatment: Claude stages the run and the business owner is the one who submits it. Both systems fall under this rule in payroll-prep, one of the skills in Anthropic's Small Business plugin.